A certificate that fails validation against the public CA trust store, a port other than 443, or a host without an IPv4 address each break the rules for a server that Anthropic calls for verdicts. The host also has to be publicly routable and addressed by an `https://` URL. Dual-stack hosts are fine, and Anthropic uses their IPv4 address. These conditions apply to the endpoint of Inference hooks, the Claude Enterprise feature that sends governed requests to your AI security server.